**Adding a file and seeing which files exist, in Go**

Putting a new file into Anthropic's beta Files API is a POST to /v1/files, and asking which files exist is a GET to that same path. With the Anthropic Go SDK, the POST is `client.Beta.Files.Upload`, which yields one `*anthropic.BetaFileMetadata`. The GET is `client.Beta.Files.List`, which yields `*pagination.PageCursor[anthropic.BetaFileMetadata]`. Neither call takes a file ID as an argument; each takes the context and its own params struct.

```go
// uploadParams: anthropic.BetaFileUploadParams
meta, err := client.Beta.Files.Upload(ctx, uploadParams)

// listParams: anthropic.BetaFileListParams
page, err := client.Beta.Files.List(ctx, listParams)
```